**Q: Which Claude Agent SDK Excel Demo script shows data validation?**

That is the Budget Tracker. Among the Python examples in the `agent/` folder of Anthropic's Excel Demo, it is the one that produces a financial tracking spreadsheet with formulas and data validation.

Before running it, make sure you have Python 3.9+, then create and activate a virtual environment inside `agent/` and install the dependencies with `pip install -r requirements.txt`. From that same folder, run:

```bash
python create_budget_tracker.py
```

Although the subject is finance, the script belongs to a demonstration application. Anthropic intends the Excel Demo for local development only, and it should not be deployed to production or used at scale.